A support-ticket routing product serves sixty retail brands. When a developer tries to work out which brand a particular Claude message belonged to, the profile ID on the request is no help, because it's identical across all sixty.

That sameness is how the whole-application path of Enterprise Frontier Safeguards (EFS) on Claude Platform works. One user profile covers the entire application when the builder answers No about end users and holds the key and bucket, and such a profile doesn't distinguish one customer from another. The link has to come from the application's own records: log the ID that you use for the customer together with each message ID. For the routing product, every log entry pairs its internal brand identifier with the message ID, so a message can be traced to its brand later.